# Reading the context usage response in the TypeScript Agent SDK

The TypeScript Agent SDK (`@anthropic-ai/claude-agent-sdk`) reports how full a session's context is through `getContextUsage()`, a method on the Query object that `query()` returns. The method's return type is `SDKControlGetContextUsageResponse`. With the default `detail`, the response includes the payload that Claude Code renders for the `/context` command in an interactive session. For that reason the token counts arrive together with display fields such as `color` and `gridRows`, which Claude Code uses to draw the `/context` usage grid.

Four fields describe overall fullness. `totalTokens` is the session's current context usage. `maxTokens` is the window that this usage is measured against, which is the model's context window, or the lower auto-compaction window when one applies. `rawMaxTokens` holds the same value as `maxTokens`. `percentage` expresses `totalTokens` as a rounded percentage of that window.

The `categories` array splits usage into per-category totals. Every row has a display `name` and a `kind`, whose value is `"used"`, `"free"`, `"buffer"` or `"deferred"`. These are the same values that `SDKContextUsageCategory` uses. Programs should classify rows by `kind` and leave `name` for display. The `kind` field requires Agent SDK v0.3.268 or later.

`apiUsage` answers a narrower question. It records the usage from the latest API response and is not a running total for the session. It holds `input_tokens`, `output_tokens`, `cache_creation_input_tokens` and `cache_read_input_tokens`, and it can be `null`.

Three optional fields exist in the type declaration but are absent from the response: `deferredBuiltinTools`, `systemTools` and `systemPromptSections`.